**Q: After we mark a customer as eligible for Enterprise Frontier Safeguards, can we throw away the records behind our eligibility check?**

Keep them. Marking a customer's user profile as eligible for Enterprise Frontier Safeguards (EFS) is a statement from your platform to Anthropic, and it has two parts. You're saying that you established the customer's eligibility in the way the EFS terms require, and you're saying that you hold the required records.

Anthropic might audit those records. Discarding them would leave you unable to show what the mark told Anthropic you hold. Before anyone on your team marks a customer, confirm that the eligibility check was done as the EFS terms require and that the records exist.